While your PHP client was disconnected, a Claude Managed Agents session may have paused a tool call for approval. The reopened stream will not deliver that earlier event, so look through the listed history for any `ask` that has no confirmation and no result. Answer it the way live pauses are answered, with `result` set to `'allow'` or `'deny'` and `toolUseID` set to the event's ID. The class is `ManagedAgentsUserToolConfirmationEventParams`, shown for PHP SDK 1.0.0 or later in an unattended run, where the answer is deny.

```php
use Anthropic\Beta\Sessions\Events\ManagedAgentsUserToolConfirmationEventParams;

$client->beta->sessions->events->send($session->id, events: [
    ManagedAgentsUserToolConfirmationEventParams::with(result: 'deny', toolUseID: $event->id),
]);
```